Support engineer Hana is building an internal Go tool with three buttons: view a record, edit it, and remove it. The records are user profiles on the Claude API, and she holds the ID of each. Her hand-made edit request uses PATCH, since that is the verb she expected.

The Anthropic Go SDK (anthropic-sdk-go) has a method for each button, all aimed at /v1/user_profiles/{user_profile_id}. `client.UserProfiles.Get` reads with GET, `client.UserProfiles.Update` changes with POST, and `client.UserProfiles.Delete` removes with DELETE. Every one of them takes a context, the profile ID and a params struct.

```go
// query:  anthropic.UserProfileGetParams
// params: anthropic.UserProfileUpdateParams
// body:   anthropic.UserProfileDeleteParams
current, err := client.UserProfiles.Get(ctx, userProfileID, query)
updated, err := client.UserProfiles.Update(ctx, userProfileID, params)
deleted, err := client.UserProfiles.Delete(ctx, userProfileID, body)
```

`Get` and `Update` hand back a `*anthropic.UserProfile`. `Delete` has a different result type, `*anthropic.DeletedUserProfile`.